The OnePay integration for Claude has one transaction tool for each of the five OnePay account types named in its marketplace listing. Banking has `get_banking_transactions`, Credit Card has `get_credit_card_transactions`, Pay Later has `get_pay_later_transactions`, Invest has `get_invest_transactions`, and Crypto has `get_crypto_transactions`. These five are part of the 20 tools that the listing shows.